**An unexpected suggestion about the README**

Jonas runs his usual check on the `acme-tools` plugin marketplace and sees a new block of text about the `deploy-helper` README. He worries that it will turn his build red.

It won't. The `Advice` block in the output of Claude Code's `claude plugin validate` appears when a plugin's README has no line that installs the plugin from a marketplace. Advice is neither an error nor a warning, and it doesn't change the verdict: Jonas's run still ends with `Validation passed`. It requires Claude Code v2.1.295 or later.

The block names the README and offers a line to add:

```text
/plugin install deploy-helper --marketplace acme/tools
```

That form of the install line works in one step on Claude Code 2.1.275 or later.